**Keeping thin colored lines sharp in JPEG crops sent to Claude**

Colored chart lines only 1-2 px thick can smear in a magnified JPEG crop when 4:2:0 chroma subsampling is applied, since that scheme discards half of the color detail. A tool that enlarges chart regions for Claude needs those lines intact. The zoom tool in the Claude Cookbook, written in Python with Pillow, retains full color resolution by saving each JPEG crop with two options, `subsampling=0` and `quality=92`, equivalent to this call:

```python
image.save(buffer, format="JPEG", quality=92, subsampling=0)
```